Rosa has just joined an insurance agency as its only programmer and has been asked to build a chat integration for Zoom. She has an ordinary staff login, is neither the owner nor an admin, and wants to know what access to request.

The `build-zoom-team-chat-app` skill in the Zoom plugin for Claude lists two system requirements for a Zoom Team Chat integration. The first is a Zoom account. The second is one of three standings on that account: account owner, admin, or having the "Zoom for developers" role enabled.

Rosa meets the first requirement, and the developer role would satisfy the second without making her an admin. It is enabled under User Management → Roles → Role Settings → Advanced features → Enable Zoom for developers. She can include that path in her request so that the setting is easy to find.